Complex jobs trip up a data-pipeline repair agent that runs on `claude-sonnet-5`: it patches one broken transform, then finds that the fix breaks three downstream tables. The analytics team wants better judgment and is split between holding spend flat and getting the best possible results.

For teams already running Sonnet on complex tasks, Claude Platform's advisor tool lets Sonnet stay as the executor (the model doing the work) while consulting a higher-tier advisor model mid-generation. The choice of advisor follows the priority. An Opus advisor keeps total cost similar or lower. A Claude Fable 5.2 advisor (`claude-fable-5-2`) maximizes the quality lift.

Setup in the Messages API takes the beta header `advisor-tool-2026-03-01` and a `tools` entry of type `advisor_20260301`, named `advisor`, whose `model` is the chosen advisor and forms a valid pair with the executor. Results are task-dependent, so the team should compare both on its own repair jobs.